Granola's plugin for Claude offers three ways to get at meeting material, according to its Claude Marketplace listing. A user can search meetings by topic, person, company or date. They can browse the folders they have in Granola, the AI notepad for meetings. They can also pull exact quotes from transcripts, although transcript access needs a Granola Business or Enterprise plan.